**Sample data that ships with the Excel demo agent**

*I'm just getting started with the Excel agent from Anthropic's claude-agent-sdk-demos repo and don't have a spreadsheet handy. Do I have to make up my own data, or does it come with examples?*

It comes with examples. The `excel-demo/agent` folder in anthropics/claude-agent-sdk-demos includes two sample data files and a template. `Budget_Tracker.csv` has sample budget data, `Income_Tracker.csv` has sample income data, and `budget_tracker_template.py` is a Python template for budget tracking. With the virtual environment activated, you can pass the budget file to the xlsx skill's formula recalculation script, here with a 30-second timeout:

```bash
python .claude/skills/xlsx/recalc.py Budget_Tracker.csv 30
```